**`resourceLinks` in `tool_use_result` (TypeScript Agent SDK)**

`resourceLinks` is an array of `SDKMcpResourceLink` entries found on `tool_use_result`, the structured output field of `SDKUserMessage`, when an MCP tool's result contains `resource_link` blocks. It requires Agent SDK v0.3.257 or later. Claude sees each link as a line of text in the `tool_result` block, so apps should render the server's files from the array instead of parsing that text. Claude Code leaves the array out when there are no links and on results from subagents. It keeps at most 50 links per result and stops adding at 64 KiB of serialized JSON.

```typescript
function links(message: SDKUserMessage): SDKMcpResourceLink[] {
  const result = message.tool_use_result as { resourceLinks?: SDKMcpResourceLink[] } | undefined;
  return result?.resourceLinks ?? [];
}
```